**Q: SSO is configured. How do I make it mandatory?**

Use the toggles on the **Organization and access** page, under the **Authentication** section. There are two: **Require SSO for Claude** and **Require SSO for Console**. You can turn on either one or both, so single sign-on can be mandatory for Claude, for Claude Console, or for each of them. With a toggle on, users must log in through "Continue with SSO."

Check first that users are correctly assigned to the Anthropic app in your Identity Provider, because enforcement can leave unassigned people unable to log in. It also helps to review what happens to existing users when SSO is enabled. Either toggle can be switched off at any time, which makes SSO optional again.